# Review of a draft copyright notice to Anthropic

A writer believes that a Claude user is infringing the copyright in her short story and asks a colleague to check her draft claim before it goes to Anthropic.

> To Anthropic: I wrote the short story "Harbor Lights." Someone using Claude has copied it. I never agreed to this. Please act.

Written copyright claims to Anthropic have six mandatory parts, and the colleague marks the draft against them.

| Required part | Status in the draft |
|---|---|
| Signature | Missing |
| Description of the copyrighted work | Present |
| Location of the material on the platform | Missing |
| Contact information | Missing |
| Good-faith belief statement | Incomplete |
| Accuracy and authority statement | Missing |

**On the signature.** The draft is unsigned. It needs the signature of the person authorized to act on behalf of the owner of the copyright interest. Signing in ink or signing electronically are both acceptable.

**On good faith.** "I never agreed to this" speaks only to the owner's permission. The required statement is wider: the claimant declares a good-faith belief that the disputed use is not authorized by the copyright owner, by the owner's agent, or by the law.

**On accuracy and authority.** A second, separate declaration is needed, and this one is made under penalty of perjury. It says two things: that the information in the notice is accurate, and that the claimant is the copyright owner or is authorized to act on the owner's behalf.

The colleague returns the draft with a request to add those three pieces, to say where the material appears, and to supply a way to be reached.